Partial text would land in the Linear issue if a tool paused for confirmation, because a Claude Managed Agents session waiting on an `always_ask` tool goes idle, and idle is the signal that makes the bridge post. With nowhere to approve a step, the Linear bridge quickstart in anthropics/claude-quickstarts lets every tool run unprompted. Building approvals from Linear's `elicitation` activity and the `user.tool_confirmation` event would justify returning risky tools to `always_ask`. Until then, `agents/linear-assistant.md` declares `permission_policy: {type: always_allow}` on the toolset.